An API key for the Claude API is a credential that an agent in Claude Managed Agents (beta) should not receive, and the same holds for a Claude API access token. The rule covers any environment, meaning any sandbox configuration where the agent runs, whichever networking mode it uses. Placing the key or token in a vault does not create an exception. A `limited` cloud environment whose `allowed_hosts` lets the sandbox reach `api.anthropic.com` is subject to the rule too.